Summing many expense records precisely is a job for Python code rather than for a model reading each record. Delegating it has a second advantage: fields that do not matter to the answer, like receipt URLs and merchant locations, stay out of the model's context entirely, and the load on the model drops. In a Claude Cookbook example dated November 24, 2025, `claude-sonnet-4-6` handed its arithmetic and aggregation to code in the code execution environment this way, using Programmatic Tool Calling (PTC) on the Claude API.